**Q: Finance flagged premium-priced requests right after we swapped Claude Opus 4.6 for Claude Opus 5.6. Nobody turned on anything new. Where should I look?**

Search your request code for `speed: "fast"`, the setting that asks for fast mode. Claude Opus 4.6 can accept that value and still run the request at standard speed, so an old setting can sit in the code unnoticed. Once the model is Claude Opus 5.6, the same requests are billed at premium prices wherever that model has fast mode, which includes Claude Models on Google Cloud (Anthropic managed and Google managed).

To stay at standard speed in the Messages API, delete `speed`, along with the `fast-mode-2026-02-01` beta header if you send it. Where Claude Opus 5.6 has no fast mode, the leftover setting returns an error instead.